Siloed context is information that stays with one person when teammates use AI individually, the mode Claude Academy calls single-player AI. Its effect on agent performance is tied to team growth. The course "Building effective human-agent teams" states that the faster a team grows, the greater the impact siloed context can have on how agents perform. The lesson invites learners to adjust a team's size and its style of AI use to watch what gets duplicated.